A security manager at a large logistics company heard in early September 2026 that Anthropic had something new for enterprise customers, and she wanted to know whether she could use it right away or only sign up. The item was Enterprise Frontier Safeguards (EFS), which Anthropic announced in the Claude changelog on September 1, 2026. The changelog entry separated two timings. Eligible enterprises could request access as of that date, while the rollout of EFS would begin later that fall. For her planning, this meant that a request could go in immediately if her company was eligible, but EFS itself was not yet available on the day of the announcement.